HealthEx is a plugin listed in the Claude marketplace on claude.com. It connects Claude to a user's health records, and its tagline reads "Connect your health records for personalized insights." According to the listing, the connection enables personalized insights and proactive health management through secure data access. The page for HealthEx carries an "Add to Claude" link along with a list of the tools that the plugin provides.